Ten tools appear on the Claude marketplace page for the lemlist plugin. Five of the names begin with `get_`: `get_campaign_details`, `get_campaign_sequences`, `get_inbox_conversations`, `get_lemleads_filters` and `get_settings`. The remaining five lemlist tools named on that claude.com listing are `create_campaign_with_sequence`, `lemleads_search`, `load_skill`, `push_leads_to_contacts` and `search_help_center`.